The scope `read:academy` lets an Enterprise Admin API key list Claude Academy enrollments, the records of members in Anthropic's courses on using Claude. It comes with two restrictions. First, it can't be attached to a key that already exists, so the Claude Enterprise organization's primary owner has to create a fresh key in claude.ai. Second, the resulting key reads only the organization in which it was created. Organizations with HIPAA readiness enabled can't use the enrollments endpoint.